A README and a LICENSE file are the two files that the plugin-structure skill's manifest reference recommends including when a Claude Code plugin is distributed. The README documents installation and usage. The LICENSE file goes in the plugin root, the directory that also holds `.claude-plugin/`. Both items belong to the reference's distribution best practices, and the skill itself is part of the plugin-dev plugin in anthropics/claude-plugins-official.